**Sizing a large request to Claude on Bedrock**

*An archivist scanning old catalogs asks:* How much material fits into a single Claude request on Amazon Bedrock's `bedrock-runtime` endpoint? I have hundreds of page images.

Two ceilings apply, and you must stay under both. The first is the context window, measured in tokens: 1M for Claude 4.6 and later models, and 200k for Claude Opus 4.5, Claude Opus 4.1, Claude Sonnet 4.5 and Claude Haiku 4.5. The second is measured in bytes: Bedrock caps a request payload at 20 MB. With large documents or many images, the 20 MB cap might be the one you hit first, even when the token count is still within the window. For a stack of scanned pages, check the total request size along with the tokens.